**Glossary: identifiers in Safety Case files**

Enterprise Frontier Safeguards (beta) uses several kinds of ID in the files of a Case bucket, the storage that holds Safety Cases and their Transcripts. A Safety Case is Anthropic's request to investigate a set of messages, and a Transcript is a readable copy of one of those messages.

**`rvc_...`** identifies a Safety Case. It names your response file, which goes to `review-responses/<case_id>.json` on Amazon S3 or `<organization ID>/review-responses/<case_id>.json` on Google Cloud Storage. The file's `case_id` field must repeat the ID that is in its name.

**`rvn_...`** identifies a Safety Notice, a message from Anthropic about Safety Cases or about the organization. A notice file is at `review-notices/<id>.json`, and Anthropic never changes it. Some notices have no file, while the Safety Cases API lists all of them. An `rvn_` ID doesn't name a response file.

**Message ID**, such as `msg_01XFDUDYJgAACzvnptvVoYEL`, is the `id` of a Transcript. Alongside it, the Transcript records `request_time` (when Anthropic recorded the message), `source` (where the message came from) and `schema_version`.

**`organization_uuid` and `workspace_uuid`** name the organization and workspace that sent the message. The workspace value in a Transcript is a UUID, which differs from the `wrkspc_` form of the workspace's ID. It is `null` if the message names no workspace.

**`sesn_...`** identifies a Claude Managed Agents session. In a Transcript from such a session, it occupies `request.metadata.user_id`, replacing your own user ID. The same Transcript shows `claude-managed-agents` as `request.model` and `null` as `response`. Its `request.messages` has placeholder wording that can change, so don't parse it.